**How do I turn raw Zoom Linux SDK captures into an MP4 or WAV?**

The Zoom Meeting SDK Linux reference in the partner-built Zoom plugin (anthropics/knowledge-work-plugins) does it with FFmpeg. Raw files have no headers, so each input is preceded by its format flags, and the `640x360` video size should match your own output.

```bash
# Convert YUV to MP4
ffmpeg -video_size 640x360 -pixel_format yuv420p -f rawvideo -i video.yuv -c:v libx264 output.mp4

# Convert PCM to WAV
ffmpeg -f s16le -ar 32000 -ac 1 -i audio.pcm output.wav

# Combine video + audio into MP4
ffmpeg -video_size 640x360 -pixel_format yuv420p -f rawvideo -i video.yuv \
       -f s16le -ar 32000 -ac 1 -i audio.pcm \
       -c:v libx264 -c:a aac -shortest output.mp4
```

The first command encodes video with `libx264`, and the second writes the PCM audio as WAV. The third takes both raw inputs and adds `-c:v libx264 -c:a aac -shortest` to produce one MP4.